Stream error recovery on the Claude Messages API means resuming an interrupted streaming request from the point where it broke off. For Claude 4.5 models and earlier, this works when the interruption came from network issues, timeouts or other errors, and it saves re-processing the entire response. Streams with structured outputs or strict tools are the exception: discard their partial output and send the request again.